**Choosing a model for a long-running coding agent**

An engineer's coding agent calls the Claude API directly and works for hours on refactors. He's comparing models and wants whichever he picks to shrink its history without halting the work.

Background compaction handles that by producing a summary while the agent continues on its full history. It's a Messages API beta requiring `compact-2026-09-04`. On the Claude API it works with:

- Claude Fable 5.2, 5.1 and 5
- Claude Mythos 5.2, 5.1 and 5, plus Claude Mythos Preview
- Claude Opus 5.6, 5.5, 5, 4.8, 4.7 and 4.6
- Claude Sonnet 5.6, 5.5, 5 and 4.6
- Claude Haiku 5.5

Claude Mythos Preview deserves attention if he later moves the agent to a cloud provider. No platform other than the Claude API lists that model for background compaction.